# Comparing Four Ways Claude Code Can Stall

The Claude Code Troubleshooting Guide in Anthropic's `anthropics/claude-code-monitoring-guide` repository describes several problems that can look alike from the keyboard but have different fixes.

| Symptom | What the guide advises |
|---|---|
| Unresponsive after telemetry was enabled | Reinstall cleanly, clear the cache and config, restart |
| Hangs or freezes during an operation | Press `Ctrl+C`; if still unresponsive, close the terminal and restart |
| ESC key not working in a JetBrains IDE | Remove one terminal shortcut |
| High memory usage with a large codebase | Reduce context, restart, ignore build directories |

A hang that follows enabling telemetry gets the heaviest treatment. The guide suggests a clean installation, then clearing the cache and config, and finally restarting Claude Code with a fresh configuration:

```bash
npm uninstall -g @anthropic-ai/claude-code
npm install -g @anthropic-ai/claude-code
rm -rf ~/.config/claude-code/
```

A freeze in the middle of an operation is handled more lightly. `Ctrl+C` cancels the current operation, and closing the terminal and restarting is the fallback.

The ESC problem concerns JetBrains IDEs (IntelliJ, PyCharm), and its fix is in the IDE's settings. Go to Settings → Tools → Terminal, click "Configure terminal keybindings" and remove the "Switch focus to Editor" shortcut.

For excessive resource use on large codebases, the guide recommends running `/compact` regularly to reduce context size, closing and restarting between major tasks, and adding build directories to `.gitignore`:

```gitignore
node_modules/
dist/
build/
.next/
```